**Q: Filling in a feature comparison table. What goes in the ZDR and HIPAA columns for async tools in Claude Managed Agents?**

A: Put "not eligible" in both, with a footnote on the first.

For zero data retention (ZDR), async tools are not eligible, with one exception: self-hosted Managed Agents under Legacy ZDR. For HIPAA, they are not eligible, and that status is not specific to async tools, since it applies to all Managed Agents sub-features.

If your table has a retention column, note that Managed Agents sessions are stateful resources. A session's transcript persists until you delete it. You can also mark the feature as beta, with the required beta header `managed-agents-2026-04-01`.